The cold-start-interview skill, which sets up the privacy-legal plugin in anthropics/claude-for-legal, tells Claude to assume that an answer probably already exists in writing. Its examples are a company description, playbook, escalation matrix, style guide, handbook, jurisdiction list and matter portfolio. For information of that kind, Claude is to prompt for a link or a paste before asking the user to type it from memory. The default ask for anything longer than a sentence is "Paste a link or a doc, or give me the short version."